**Will unreviewed Auto mode actions just run after February 16, 2027?**

*My understanding is that once Claude Code's built-in safety check is gone, Auto mode in Claude Desktop on 3P runs anything the provider didn't review. That worries me. Am I right?*

No, unreviewed actions aren't waved through. The built-in safety check, which reviews Auto mode actions when the model provider doesn't, ends on February 16, 2027, at 10 AM Pacific Time (18:00 UTC). From then on there are two outcomes. A session that receives the provider's review behaves the same way it did earlier. An action that needs a review but gets none either waits for a user to approve it or doesn't run.

To keep Auto mode working, confirm before that date that your provider reviews actions for each model your users can select.